A student building a flashcard app for art vocabulary wants to show Claude a picture and ask about it. The first draft put the picture and the question in separate calls, so the question arrived with nothing to look at.

One Messages API request can hold both. The `content` of a `user` message becomes a list of blocks, one for the image and one for the text. With the Python SDK and `claude-opus-5-6`:

```python
import anthropic

image_block = {
    "type": "image",
    "source": {
        "type": "url",
        "url": "https://platform.claude.com/docs/images/vision-example.jpg",
    },
}
message = anthropic.Anthropic().messages.create(
    model="claude-opus-5-6",
    max_tokens=1024,
    messages=[{
        "role": "user",
        "content": [image_block, {"type": "text", "text": "What is in the above image?"}],
    }],
)
print(message)
```

Anthropic's example uses this order, with the image block first and the text block after it, which matches the word "above" in the question. A `base64` image block fits in the same position.